**Stopping a streamed Claude API call on time**

To keep a task within its time limit, a streamed call made with the Anthropic Python SDK can be given the seconds still available as its `timeout`, while a timer closes the stream at the cutoff. `TimeoutError` follows, and the call is not attempted again.

```python
request["timeout"] = deadline - start
with api.stream(**request) as stream:
    left = max(0.0, deadline - time.perf_counter())
    watchdog = threading.Timer(left, stream.close)
    watchdog.start()
```

The bound can be exceeded. If the connection falls completely silent, it lasts until the gap without data equals the time that remained at sending. The Claude Cookbook implements this behavior in its `timed_stream()` helper, through the `deadline` argument.